**Meridian's case mix and per-kind scores**

The eval set in Claude Academy's fictional Meridian example holds 50 cases of three kinds: 30 typical reports, 10 reports covering several projects at once, and 10 reports with no risk section. Each Claude model's score is broken down by those kinds. In the run recorded in August 2026, Claude Haiku 4.5 scored 90% on typical reports, 100% on multi-project reports, and 50% on missing-risk reports. The task was extracting project ID, schedule status, and top risk with one prompt, and results will differ on newer models.